**Bypassing the proxy for Claude Code artifacts with NO_PROXY**

*Question:* Our proxy refuses the tunnel when Claude Code reads artifacts. I figure I'll add `.claudeusercontent.com` to `NO_PROXY` and cover everything at once. Any reason not to?

*Answer:* Yes, that entry is too broad. It also bypasses the proxy for `bridge.claudeusercontent.com`, which organizations with IP allowlisting need to keep on the proxy. Artifact content comes from `*.frame.claudeusercontent.com`, so add only this entry to `NO_PROXY`:

```text
.frame.claudeusercontent.com
```

With that entry, Claude Code skips the proxy for the artifact host. This approach applies only if your network lets Claude Code reach that host directly.